**Roughly 22 minutes per pass, stated up front**

Before approving anything, Anthropic learned how large one evaluation pass would be: 114 cases at 1 rep on `claude-opus-5`, taking roughly 22 minutes. That estimate opened the last of four preliminary questions. With tasks, temperature, caching, grader and simulated user all frozen by the plan, the search moved just the model, the effort level and the prompt. This was the first search on the tau2-bench retail agent benchmark driven by the Claude API skill's `hillclimb` command, run September 6, 2026.